# Self-test: vault credentials and upgrades in the Anthropic Terraform provider

Try each question before reading its answer. All of them concern the Anthropic Terraform provider, where `anthropic_beta_vault_credential` is the Managed Agents resource that holds a vault credential.

**1. An agent's `mcp_servers` entry points to one URL, and the credential's `mcp_server_url` holds a different URL. Both were written for the same service. Is this configuration correct?**

No. The API pairs a vault credential with an agent's MCP server by URL alone, so nothing else links them. Set `mcp_server_url` to the same URL that the agent's `mcp_servers` entry uses.

**2. The service behind that MCP server offers both OAuth and long-lived static tokens. Which do you configure?**

Choose an `mcp_oauth` credential with a refresh token. That preference applies wherever the service supports OAuth.

**3. A new provider release raises only the minor version number. Can you assume your configuration works unchanged?**

You can't. The provider generally follows the conventions of Semantic Versioning 2.0.0, but a minor version can still carry some backward-incompatible changes.

**4. Why might a resource block that works today need editing after an upgrade?**

The provider is in beta. Resource types and their arguments can change in ways that require you to update your configuration.

**5. What lets your team decide when to take a new release?**

The Terraform lock file. Commit it to the repository, and the timing of each provider upgrade becomes your choice.